**Q: Can I ship a zip of templates and a minified script inside a skill that my directory connector serves to Claude?**

Leave both out. Skills from directory connectors are scanned by Anthropic, and a scanned skill served over MCP must exclude three kinds of files:

* archives
* compiled or minified code
* system files such as `.DS_Store`

The same rule holds for skills from custom connectors in Enterprise organizations that have security scanning turned on. Review the files in the skill's folder and in the `resources` of its `skills/list` entry before you publish. A local test won't flag these files, because Claude Code skips the limits on scanned skills for a server added directly, such as with `claude mcp add`.